Ad money that fails to convert can be tied up in a campaign, an ad set, a placement or a tired creative. The Adspirer Social Ads plugin for Claude has a command that looks for such spend on Meta and TikTok and suggests fixes, none of which is applied until the user gives approval. That command is `/wasted-spend`.